**Q: So I grabbed `ref_7` from a `find` result, then the tab navigated to another page. Can `form_input` in the Claude Messages API still use that reference?**

Not reliably, because references become stale after navigation or a major re-render. They are also scoped to the tab that produced them, so a reference belongs to the tab where it was returned.

The `target` of the browser toolset's `form_input` action is a `BrowserRefTarget`. It has `type: "ref"` and a `ref` string returned by a prior `read_page` or `find` result:

```json
{ "type": "ref", "ref": "ref_7" }
```

After the tab navigates, a new `read_page` or `find` call on that tab is where a current reference comes from.